Rosa wants to put her research assistant demo online tonight so that three colleagues can try it. Login is planned for a later sprint.

The Chat SDK × Claude Managed Agents quickstart from anthropics/claude-quickstarts warns against an open deployment. Identity comes from `getUser`, a function in `src/bot.ts` that is checked on every route exposing a conversation, and the demo version trusts every caller. With an unprotected URL, anyone could run research on Rosa's bill and read every transcript.

The quickstart's advice is to gate the deploy before it exists, so she turns on the hosting platform's access protection first. That protection is only a stopgap until `getUser` does real authentication. The lasting fix is to replace `getUser` with a real session lookup, such as NextAuth, Clerk or a session cookie.